The import dialog in Claude Desktop reports what it brought over once an import from Claude for Government Web, the web app, has finished. Click **Done** after checking the results. Imported conversations then appear in Claude Desktop's sidebar, and imported projects appear under **Projects**.